**`web_search` and `web_fetch` side by side**

Both web tools in the Claude Managed Agents toolset (beta header `managed-agents-2026-04-01`) accept a domain list, either `allowed_domains` or `blocked_domains`. They part ways in the respects shown below.

| | `web_search` | `web_fetch` |
| --- | --- | --- |
| Extra setting | `user_location` | `max_content_tokens` |
| Path in a listed domain | Accepted | Rejected |
| Disallowed site at runtime | Result omitted | Error result returned |

**Extra settings.** `user_location` localizes search results, and its object has the same fields as the Messages API parameter of that name. `max_content_tokens` is a positive integer that caps how much of a fetched page is placed in the context.

**Paths.** A search list may hold `example.com/blog`, provided the path has no spaces and none of `?`, `#`, `$`, `,`, `|`, `^` or `!`. A fetch list takes no path, so `example.com/*` fails validation there. For either tool, one trailing `/` on a domain is ignored. Acceptance is not a recommendation: the search provider matches a path suffix as a URL pattern and not as a strict host rule, which makes a plain hostname the preferred entry for search too.

**Runtime behavior.** Suppose each tool allows only `arxiv.org`. A search simply comes back without hits from other sites. A fetch of a page on `example.com` gives the agent an error, visible as an `agent.tool_result` event with `is_error: true` whose content names `url_not_allowed`.